**From a single question to a final answer, however many tools it takes**

One user question may lead to several rounds of tool calls before an answer arrives. In Python, a `while True` loop around the Claude Messages API covers this: request, run tools if `stop_reason` is `tool_use`, record the assistant content followed by the results, and repeat.

```python
messages = [{"role": "user", "content": user_query}]
while True:
    response = client.messages.create(
        model="claude-opus-5-6", max_tokens=1024, messages=messages, tools=tools
    )
    if response.stop_reason != "tool_use":
        return response
    tool_results = execute_tools(response.content)  # your own function
    messages.append({"role": "assistant", "content": response.content})
    messages.append({"role": "user", "content": tool_results})
```

This logic is the body of the manual pattern `complete_tool_workflow(client, user_query, tools)`. It cannot serve async tools, since such a call can still be running when the function returns.